**Is an Agent Skill's metadata written as JSON? I was about to put the name in a JSON object.**

It's YAML, not JSON. An Agent Skill's metadata is YAML frontmatter, a block set between two `---` lines that holds the `name` and `description` fields. A Skill for PDF work looks like this:

```yaml
---
name: pdf-processing
description: Extract text and tables from PDF files, fill forms, merge documents. Use when working with PDF files or when the user mentions PDFs, forms, or document extraction.
---
```

The frontmatter provides discovery information that Claude loads at startup. In the example, the first sentence of `description` says what the Skill does, and the second says when to use it.